Hana's mirror of remote Claude sessions refetches a transcript only when the session's last-updated time moves. One day a user points to messages in their chat that the mirror never picked up.

For some products, the Compliance API endpoint for retrieving remote session messages returns a session as the messages of the user's chat. Such a session can gain messages without its `updated_at` changing, so Hana should read it again periodically instead of waiting for that field.

These sessions differ in other ways. Message text that the product did not show the user is left out; the `truncated` and `content_unavailable` fields signal gaps. An entry can stand for input from outside the chat, such as a task or a reaction. For a voice call, only what was saved to the chat is returned.